**Q: I'm new to image code and was about to turn Zoom video frames into bitmaps with `SetPixel`. A colleague says locking the bitmap's memory is far quicker. Is that right?**

Your colleague is right, according to the UI Integration Guide for Zoom Video SDK Windows in the partner-built Zoom plugin (Anthropic's knowledge-work-plugins repository). Its Pattern 8 uses `LockBits` for efficient conversions such as YUV to RGB and calls it 100x faster than `SetPixel`. The pattern creates a `Format24bppRgb` Bitmap, locks it with `ImageLockMode::WriteOnly`, writes pixels through the `Scan0` pointer, and calls `UnlockBits` before returning the bitmap.

```cpp
Bitmap^ bitmap = gcnew Bitmap(width, height, PixelFormat::Format24bppRgb);
Rectangle rect(0, 0, width, height);
BitmapData^ data = bitmap->LockBits(rect, ImageLockMode::WriteOnly,
                                     PixelFormat::Format24bppRgb);
unsigned char* rgbPtr = (unsigned char*)data->Scan0.ToPointer();
// ... write pixels ...
bitmap->UnlockBits(data);
return bitmap;
```